**Adding a toolbar button or sizing video in an embedded Zoom meeting**

A developer who wants a custom button in the toolbar of a meeting embedded with the Zoom Meeting SDK for Web's Component View defines its `text`, `className` and `onClick` handler under `toolbar.buttons`. Video sizing is handled under `video`, with `isResizable` and `viewSizes: { default: { width, height } }`. Meeting information is set through `meetingInfo`, whose values are 'topic', 'host', 'mn', 'pwd', 'telPwd', 'invite', 'participant', 'dc' and 'enctype'. All three keys belong to the `customize` option of `client.init()`.

```javascript
customize: {
  toolbar: {
    buttons: [
      { text: 'Custom Button', className: 'custom-btn', onClick: () => { console.log('Custom button clicked'); } }
    ]
  }
}
```